Marta had just joined a small logistics company and was asked to build a tool that summarizes delivery complaints. Before writing any of it, she wanted proof that her laptop could reach Claude from code at all, so that later bugs could not be blamed on a broken connection.

The Claude API supports exactly this kind of programmatic check, and it takes three steps. First, she creates an API key, the credential that requests to the API need, by logging in to her Claude Console account. Second, she uses that key to make a test request to the Claude API. Anthropic's Getting started documentation has an example she can use. Third, she verifies that the request succeeded, which can include examining the response status code, the response body and any error messages. With those three steps done, she knows whether her connection to the Claude API works.